A new hire at a surveying firm has inherited a colleague's mapping project. Before changing anything, she wants to look around: see what a field form contains, inspect one record, and get statistics on an attribute. The GIS Cloud MCP server, available through the Claude marketplace, includes read tools for this kind of inspection:

```
get_attribute_stats
get_bookmark
get_current_user
get_datasource
get_feature
get_form
```

Their names show what each retrieves: attribute statistics, a bookmark, the current user, a datasource, a feature and a form. Her three questions correspond to `get_form`, `get_feature` and `get_attribute_stats`. GIS Cloud is a cloud GIS (geographic information system) platform, and its listing says the user describes what they want in plain language and Claude does it across their account.